**Square brackets and a bare `new()` in batch code**

*I've been away from C# for some years. In Claude Message Batches samples for the Anthropic SDK I see `[ ... ]` where I'd expect a list constructor. And how do I write the user's prompt in there?*

The brackets are C# collection expressions, and `new() { ... }` is target-typed, so the compiler infers the type from context. The `Requests` list of `BatchCreateParams` can be built with both. The user turn goes in `Messages`, inside each request's `Params`, as a `UserMessageParam` whose `Content` holds the prompt:

```csharp
var batchParams = new BatchCreateParams
{
    Requests =
    [
        new()
        {
            CustomID = "req-1",
            Params = new()
            {
                Model = "claude-opus-5-6",
                MaxTokens = 1024,
                Messages = [new UserMessageParam { Content = "Hello" }],
            },
        },
    ],
};
```